Two engineers at a moving-company estimator disagree about a gap. A group of models is absent from the limits listed for their mobile workspace. One says no special cap was set, and the other says the workspace can't use those models.

Which reading is possible depends on how they called the workspace list endpoint of Claude Platform's Rate Limits API.

By default, that endpoint lists only overrides, the values stored for the workspace itself. A missing group then has no override and inherits the organization-level limit.

With the query parameter `include_inherited=true`, inherited groups are listed too, so absence means something else. Either the group doesn't apply to the workspace, or the organization has no limit set for it. A model group applies when the workspace can access at least one of its models.

They should check the request for `include_inherited` before interpreting the gap.